**Q: macOS Zoom doesn't follow where I'm typing in Claude Code. How do I fix that?**

Set the environment variable `CLAUDE_CODE_ACCESSIBILITY` to `1` before you launch. Claude Code then keeps the native terminal cursor visible and disables its inverted-text cursor indicator. With the native cursor showing, screen magnifiers like macOS Zoom can track the cursor position.

```bash
export CLAUDE_CODE_ACCESSIBILITY=1
claude
```

An `export` typed in the shell lasts only for that terminal session. To keep it for every session, add the line to `~/.zshrc`, `~/.bashrc`, or your shell's profile file.